An incident can happen at the same time as a deploy without being caused by it, and the deploy may then be wrongly blamed. To guard against that mistake during a spike in card declines, a responder should read the processor's status feed first and compare against deploys afterward. Anthropic's oncall-kit repository gives this advice in its fictional card-declines reference, where the status check was promoted above deploy correlation following a failed replay, the single amendment made to that example file.